**Three endpoints, one answer on HIPAA**

Calls to `/v1/environments`, `/v1/agents` and `/v1/sessions` all fall under the data-handling status of Claude Managed Agents (beta) on the Claude API, which covers both zero data retention (ZDR) and HIPAA. Whichever sub-feature those calls serve, memory stores in self-hosted sandboxes among them, the HIPAA result is the same: not eligible.